# Questions and Answers: Why a `PluginVersion` Differs from Its Manifest

In Claude's Plugins API for Claude Enterprise organizations, Create Plugin Version returns a `PluginVersion` object. Some of its fields derive from the Plugin's manifest without copying it exactly.

**Why did `"v1.4.0"` come back as `"1.4.0"`?**
`manifest_version` is normalized for display, and a single leading `v` or `V` is removed.

**When is `manifest_version` null?**
After the prefix is removed, the value must start with a digit, be 1 to 64 characters long, and use only ASCII letters, digits, `.`, `+`, and `-`. Anything else, such as `"latest"`, yields null. Versions stored before August 2026, when claude.ai began recording the field, are null too.

**Can the number come from outside the manifest?**
For a plugin synchronized from a repository it can. The `version` of its `marketplace.json` entry may take the place of the manifest's.

**How can `description` exceed 500 characters?**
The 500-character limit applies to `description` in an uploaded manifest, and a description the manifest takes from a `SKILL.md` is cut to its first 500 characters. If that text equals the first 500 characters of exactly one distinct skill `description` in `components`, the skill's description is returned instead, and it can be longer.

**Which other fields can be null?**
`description` and `display_name` are null when the manifest declares none. `components` is null when not enumerated, `content_scan` when not scanned, `created_by` when not recorded, and `release_notes` when none were supplied. `reach` is `remote`, `privileged`, `contained`, or null. The object also has `id`, `plugin_id`, an RFC 3339 `created_at`, and `type`, which is always `plugin_version`.